**Does Claude prompt caching count as storing my prompts?**

*Okay, this has been bugging me. A cache has to keep something around, so doesn't prompt caching break zero data retention?*

It doesn't. Prompt caching in the Claude Messages API (`/v1/messages`) is fully eligible for zero data retention (Legacy ZDR and Enterprise Frontier Safeguards ZDR) and for HIPAA readiness. Your prompts and Claude's outputs are not stored. What the cache holds is KV cache representations and cryptographic hashes, kept in memory for the cache's time to live (TTL) and promptly deleted once it expires.

Cache diagnostics, a related feature enabled with `diagnostics`, has a different status: "Yes (qualified)" for ZDR and not HIPAA eligible.